**Checking secret manager access before starting the server**

Before a self-hosted Claude Managed Agents server starts for the first time, and whenever its access policy changes, confirm that it can use its secret manager. Users of Azure Key Vault should also make this check against their key vault before depending on it. The check needs no running server: it writes a test secret under the configured `prefix`, reads it back and removes it. Success shows as a final line saying `pass` together with exit code `0`. The command that does this is `cma-server validate-store`.